A subscription-box company configured its customer agent so that refunds need a supervisor's approval. The request succeeded without complaint, yet a refund went through unreviewed. Looking closely, the developer finds two underscores in the tool name where the gateway uses three.

In Claude Managed Agents on Amazon Bedrock (beta), MCP tools come from an AgentCore Gateway, and per-tool settings are entries in the MCP toolset's `configs`. A name there that matches no tool raises no error. The consequences are silent: a tool meant to be disabled can stay enabled, and when the toolset's permission policy is `auto` or `always_allow`, a call meant to be held for approval can run without it.

A successful response therefore proves nothing about the name. The developer corrects the entry to the exact name in the gateway's tool list, which has the form `<target>___<tool>`.